In the Claude Compliance API's `claude_code_credential_revoked` activity, `jti` holds the unique identifier of a revoked Claude Code credential. When the revocation was submitted as a pasted credential, the activity records it under that credential's `jti`. For such pasted submissions the `credential_type` field, which names the kind of credential, is only a best-effort value and may be wrong. That uncertainty touches neither the recorded `jti` nor the revocation, both of which are unaffected.